Mateo, a bioinformatics researcher who lives in Zsh, just received an address and a token for his institute's LLM gateway, the proxy that Claude Code will use. He wants proof that both work before he starts Claude Code.

With `ANTHROPIC_BASE_URL` and `ANTHROPIC_AUTH_TOKEN` exported in his shell, he runs this Bash or Zsh command, a one-token request naming `claude-sonnet-4-6`:

```bash
curl -sS -w '\n%{http_code}\n' -X POST "$ANTHROPIC_BASE_URL/v1/messages" \
  -H "Authorization: Bearer $ANTHROPIC_AUTH_TOKEN" \
  -H "anthropic-version: 2023-06-01" \
  -H "content-type: application/json" \
  -d '{"model": "claude-sonnet-4-6", "max_tokens": 1, "messages": [{"role": "user", "content": "."}]}'
```

If his gateway expects keys in the `x-api-key` header, Mateo replaces the `Authorization` header with `x-api-key: $ANTHROPIC_API_KEY`. A response with a `content` field means the gateway is reachable and the credential works, while `401` means the credential was rejected.